**Fixing "bypassPermissions not supported in restricted mode" in Claude Code**

When Claude Code prints `Error: bypassPermissions not supported in restricted mode`, the session asked to skip permission checks while also running in restricted mode, and Claude Code does not allow that pairing. One of the two requests has to go. Dropping the bypass request means deleting the flag or setting that turns it on, for example `--dangerously-skip-permissions`. Keeping bypass, which should be used only in isolated containers or VMs, means launching without `CLAUDE_CODE_RESTRICTED` and without the flag that enables restricted mode, `--restricted`, available from Claude Code v2.1.248.